Alias ARNs and multi-Region keys are the two inputs that Anthropic rejects when you add a customer-managed encryption key (CMEK) on Claude Platform on AWS. An alias ARN identifies the key's alias, such as `anthropic-cmek`, and not the AWS KMS key itself. Giving the key an alias is fine, but the Claude Console needs the key's own ARN. The key also has to be created as a single-Region key.